Three weeks into planning, a postdoc learns that his central idea has a serious flaw, and he is tempted either to ignore it or to throw everything away. The iteration protocol in the Skill 9 Meta-Framework, part of the scientific-problem-selection skill in Anthropic's Bio-Research plugin, sets out a path for a major revision.

He first pauses and acknowledges that the process is working, since it caught a problem. Next he returns to the indicated skill, usually Skill 1 (ideation) or Skill 2 (risk assessment). He brings forward what he learned and doesn't start from scratch. Then he runs the revised idea through the workflow again, which the protocol says is faster the second time.

Another loop after that is acceptable too. The framework holds that multiple iterations are better than years on the wrong project.